**Design note: a monitor for sessions from scheduled deployments**

We are building a Java service that attaches to sessions started by Claude Managed Agents scheduled deployments and answers their tool calls. Some of the deployments use async tools, the mode in which the agent keeps working while calls run. This note records how the service handles the `async_tools` setting.

**Read the mode from the session.** A deployment takes `async_tools` on create and on update, and every run's session copies the value. After an update, the new value holds from the next run onward, so the deployment's current setting may not describe a session from an earlier run. Since each session response includes `async_tools`, the service reads it there.

**Guard the read on self-hosted servers.** A self-hosted Claude Managed Agents server returns sessions without the field. In the Java SDK, reading it there throws an error, and the C# and PHP SDKs behave the same way. The service skips the read when it targets such a server.

**Expect calls from several threads.** When the setting is on, it extends past the primary thread to subagents and workflow-run threads. Their waiting calls arrive on the session stream as they occur, and the service handles them from that stream. Advisor threads and outcome evaluation threads are not covered.

**Treat deployment edits as checked operations.** The API tests model support for async tools at two points: when the setting is turned on, and when the agent is changed while the setting is on. Our tooling for editing deployments has to account for the check in both operations.